The Porkbun MCP server, listed in the Claude marketplace, supports allowlists that are set per API key. There are two kinds: domain allowlists and IP allowlists. According to the listing, they let a user scope a key to exactly what an agent should touch, and they are one of the features that make the server suited to autonomous use.